# Code review: parsing Compliance API activities in Python

This function handles items from the `data` array that the Compliance API returns at `GET /v1/compliance/activities`.

```python
def summarize(a):
    t = a.get("type")
    if t in ("claude_chat_snapshot_viewed", "claude_chat_snapshot_deleted"):
        return a["claude_chat_id"]
    if t == "claude_artifact_connector_share_created":
        return {"created": "new", "replaced": "redo"}[a["action"]]
    if t == "claude_artifact_connector_share_revoked":
        return REASON_LABELS[a["reason"]]
    if t == "claude_artifact_exported":
        return FORMAT_LABELS[a["export_format"]]
```

**Snapshot branch.** Indexing `claude_chat_id` can fail. On both `claude_chat_snapshot_viewed` (a chat snapshot was viewed, by an authenticated or a public, unauthenticated viewer) and `claude_chat_snapshot_deleted` (a user deleted or unshared one), the chat ID is optional and nullable. Return `claude_chat_snapshot_id`, which both types always include.

**Share created branch.** This activity records a member sharing a connector (MCP server) on an artifact. Its `action` is `created` for a new share, or `replaced` when the member's earlier share of that connector on that artifact gave way to one with a new set of approved calls. More values may be added, and unknown ones should count as `created`. The value `unspecified` is never emitted.

**Share revoked branch.** The `reason` is `withdrawn`, `replaced` or `sharer_lost_edit_access`. Again `unspecified` is never emitted and the list can grow, but the fallback here is `withdrawn`.

**Export branch.** Current `export_format` values are `csv`, `docx`, `html`, `image`, `markdown`, `pdf`, `pptx`, `text`, `video`, `xlsx`, `zip` and `unspecified`. In this field `unspecified` is meaningful: it stands for any other format. New values may be added, so pass unknown ones through.

```python
def summarize(a):
    t = a.get("type")
    if t in ("claude_chat_snapshot_viewed", "claude_chat_snapshot_deleted"):
        return a["claude_chat_snapshot_id"]
    if t == "claude_artifact_connector_share_created":
        return "replaced" if a["action"] == "replaced" else "created"
    if t == "claude_artifact_connector_share_revoked":
        known = ("replaced", "sharer_lost_edit_access")
        return a["reason"] if a["reason"] in known else "withdrawn"
    if t == "claude_artifact_exported":
        return a["export_format"]
```